**`connection refused`, `lookup`, `i/o timeout`: one fix for three messages**

`connection refused` shares its remedy with `i/o timeout` and `lookup` on a self-hosted Claude Managed Agents server. Any of the three can be part of a message in the server log or in the output of the `check-mail` command. First verify that `mail.host` and `mail.port` hold the right values. Then confirm that the server is able to reach that host and port directly. After a fix, restart the server.